A long weekend is coming, and the Amazon S3 bucket behind a museum audio-guide assistant broke on Friday afternoon. The developer wonders whether the repair can wait until Tuesday.

Waiting could cost data for good. The bucket is the workspace's customer-owned storage for Enterprise Frontier Safeguards (EFS, in beta), where Anthropic writes Sealed Safety Data. On Claude Platform, Anthropic deletes whatever it hasn't recovered about 72 hours after that data was sent, so Friday's data would pass that mark on Monday.

On Claude Platform on AWS the time can be shorter than that, which is why the Anthropic account team should hear about a failure as soon as it's noticed. On either platform, the developer should restore the bucket now and leave time for Anthropic's recovery, which runs after the restore and isn't guaranteed to succeed.